The Anthropic TypeScript SDK (`@anthropic-ai/sdk`) supports the Jest test framework under two conditions: Jest must be version 28 or greater, and the tests must run in the `"node"` environment. Jest's `"jsdom"` environment is not supported at this time. React Native is also currently unsupported as a runtime for the SDK. Developers interested in other runtime environments can open or upvote an issue on the `anthropics/anthropic-sdk-typescript` GitHub repository.